An owner of a parent organization tries to create a new API key with compliance access and finds that he can't, although the key his team made last month still works. He wonders whether someone changed a setting.

The Compliance API activity feed shows it. `GET /v1/compliance/activities` returns `parent_organization_settings_updated` activities with an `updates` array. An update of type `compliance_keys_disabled` records a change to the parent organization setting that stops its owners and admins from creating API keys with compliance access.

```json
{
  "type": "compliance_keys_disabled",
  "previous_value": false,
  "current_value": true
}
```

The setting's scope explains why the older key still works: existing keys aren't affected, and neither are the keys of the parent's organizations. Both `current_value` and `previous_value` are optional booleans that can be null.